**What fields come back for a GitHub repo resource?**

*I'm about to define a struct for the response when the session resource I fetch is a repository. What keys should I expect from the Claude API's Get Session Resource endpoint (Managed Agents beta)?*

The documented 200 example for a GitHub repository resource has seven top-level fields: `id`, `created_at`, `mount_path`, `type`, `updated_at`, `url` and `checkout`.

```json
{
  "id": "sesrsc_011CZkZCKr6eXym1gWMPdQiu",
  "created_at": "2026-03-15T10:00:00Z",
  "mount_path": "/workspace/example-repo",
  "type": "github_repository",
  "updated_at": "2026-03-15T10:00:00Z",
  "url": "https://github.com/example-org/example-repo",
  "checkout": {
    "name": "main",
    "type": "branch"
  }
}
```

Here `type` is `"github_repository"`, and `checkout` is a nested object, not a string. This example covers repositories only; files and memory stores are separate object types.